**Briefing: when administrators save plugin versions in claude.ai**

Automation built on the Plugins API (Claude Enterprise organizations only, using an Enterprise Admin API key) is often written as though the pipeline were the only publisher. An administrator can also save a version in claude.ai, and that affects both release and security jobs.

**For the release pipeline.** Pinning a plugin means setting `served_version_id` so that members stay on a chosen version. The pin always stops the pipeline's own uploads from being served, but a version saved by an administrator in claude.ai is not always stopped. Two habits follow. First, send `POST /v1/organizations/plugins/{plugin_id}` on every run, including runs that promote no build, naming the version you want served even when it is served already. Each success sets the pin through the API again and cancels any wait. Second, take that ID from the pipeline's own record of what it has set. Copying it from `served_version_id` could reaffirm a version that came from claude.ai.

**For the security job.** The `updated_at` timestamp normally marks new content or a new served version. A waiting version moves it on becoming the served version, though not necessarily when it is stored. Comparing `latest_version_id` with last run's value catches it. A change to `content_scan` alone, such as a late verdict, leaves `updated_at` untouched as well.

The plugin object's `reach` (how far a version reaches on members' machines and beyond) and `content_scan` (its scan result) describe the served version only. When `latest_version_id` and `served_version_id` differ, list the versions with `GET /v1/organizations/plugins/{plugin_id}/versions` and check the newer one. Because `reach` is a stored value, it can understate the reach of an older version.